**Worked example: a bench scientist's first day with the course**

Priya works at the bench and has decided to take AI Fluency for Scientists, a beta course on Claude Academy. She sees that lessons last 2 to 7 minutes and that most are hands-on exercises in Claude. At one module per weekday she will be done in about eight weeks, so she plans for that pace.

The first lesson, "Set a daily reminder," takes her 2 minutes. It asks for a usually quiet 10-minute stretch, and she picks an incubation that she runs each morning at 10:30. She opens claude.ai, starts a new chat and pastes the sample prompt with her time filled in:

```
Set up a scheduled task that runs every weekday at 10:30 am for the next eight weeks.

Each time, remind me to do the next module of my course, AI Fluency for Scientists. Give me one short line of encouragement and this link: academy.claude.com/courses/ai-fluency-for-scientists

Send it by email if you can. If you can't, tell me where I will see it.
```

The eight weeks in the prompt match the length of the course at her pace. If she misses a morning, she will continue from where she stopped.

That lesson opens the part called "Lay the groundwork," which comes before she gives an AI her work. In it she develops a plan for how she will collaborate with an AI and what data she feels comfortable sharing with it. She will finish that part with an understanding of different approaches to collaborating with AI, and with rules for what she wants to share.